Twenty-five parallel tool calls and their twenty-five results use up just two positions of the backward cache search on the Claude API, assuming the calls are consecutive and the results are consecutive. Such a turn alone does not move the entry written by the previous request beyond the 20-block limit. Claude prompt caching achieves this by treating an unbroken run of `tool_use` blocks as a single lookback position, and an unbroken run of `tool_result` blocks as another.